A Claude Enterprise tool that must change the organization's IP allowlist through the Admin API (beta) needs an Enterprise Admin API key with `write:ip_allowlist`, which covers reading too. When the tool only looks at the list, `read:ip_allowlist` is sufficient. If it reads other organization data along with the list, the fitting scope is `read:org_audit`, which does not allow replacing the list. A single one of these scopes is enough for access.